**Why can't Claude Code search the web on Amazon Bedrock, and what else am I giving up?**

Web search relies on a server-side capability that not every provider exposes, and it isn't available on Bedrock. For web lookups, use the WebFetch tool and give it a specific URL.

On Amazon Bedrock (`CLAUDE_CODE_USE_BEDROCK`), Claude Code also lacks fast mode, the deprecated Advisor, Channels, the analytics dashboard, server-managed settings, and the `/design-sync` and `/import` commands. Everything that needs a Claude subscription with a claude.ai sign-in is missing too, including cloud sessions, Remote Control, the Chrome extension, and `/schedule`. Desktop is the partial exception, reachable only via Claude Desktop on 3P.